**Our owners review the audit log every month. When our offboarding tool signs someone out of claude.ai through the Admin API, will they see a separate "API" event, distinct from what the button in the UI produces?**

No, both paths share one event name. In a Claude Enterprise organization, every Admin API request that signs a member out everywhere (a beta capability) and runs to completion is logged as `org_user_trusted_devices_revoked`. The **Sign out everywhere** action on the Members page writes that identical event. Your owners will find it in the audit log export, which they download in claude.ai, so a search for that one name covers sign-outs from your tool and from the UI. Only completed requests reach the export; one that stops partway is left out of the audit log.